**Troubleshooting: Resource Reads in the MCP Course CLI (Python)**

These entries apply to the CLI application in the Claude Academy course "Introduction to Model Context Protocol", whose client reads resources (information a Model Context Protocol server exposes for prompts).

**You are unsure which part handles an "@" mention.** The application code does. When a user types something like "What's in the @...", that code identifies a resource request and sends the MCP server a ReadResourceRequest. Resource access depends on the client having a `read_resource` function, so confirm that it is implemented.

**JSON content comes back as raw text.** Look at the branch in `read_resource` that decides how to parse:

```python
if isinstance(resource, types.TextResourceContents):
    if resource.mimeType == "application/json":
        return json.loads(resource.text)

return resource.text
```

The function parses with `json.loads` only when the resource is a `types.TextResourceContents` and its `mimeType` equals `application/json`. Any other MIME type leads to `return resource.text`. Inspect the `mimeType` that the server returned.

**A plain text document is returned unparsed.** This is the intended result. Raw text is the return value for everything outside the JSON branch, which is how one function covers both structured data and plain text documents.

**You don't know what to inspect in a response.** A resource read response includes three things: the actual content as text or data, a MIME type that tells the client how to parse it, and other metadata about the resource. For parsing questions, compare the MIME type with the content.